**Q: The Anthropic Ruby SDK jumped from 1.82.0 to 2.0.0. Why the major version bump?**

Version 2.0.0 of the Anthropic Ruby SDK (anthropic-sdk-ruby), released on 2026-10-21, added support for a new API version, `2026-10-21`, and that addition was the one item marked as a breaking change. If your app is pinned to a 1.x release such as 1.82.0 (2026-10-20), treat the move to 2.x as a breaking upgrade and test your integration before you deploy it.

The same release also shipped two ordinary features for the method that lists spend limits: a `workspace_id` filter and the `usage_tier` scope type. To filter spend limits by workspace from Ruby, you need 2.0.0 or later.